Building trust in high-stakes patent work depends partly on a model that avoids overconfidence and unsupported promises. One customer reported that Claude "tends to be appropriately measured rather than overconfident or making promises it cannot substantiate," and that it performed consistently well across multiple tasks, especially long-context, reasoning-heavy ones. The assessment is that of Angel Wang, Partnerships Lead at Solve Intelligence, quoted in Anthropic's case study of that patent AI company.